People with no coding experience can describe an application in natural language and have it built and deployed: that is the service offered by Replit, a small software company in North America. The model behind this agentic software creation platform is Anthropic's Claude, which Replit runs on Google Cloud's Agent Platform. In Anthropic's customer case study, Replit appears as a Claude Platform customer with Google as its partner.